**What "startup" means in the AWS Startups Solution Architecture plugin**

AWS Startups Solution Architecture is a plugin in the Claude marketplace. It comes from the AWS Startups Solution Architecture team, and its listing describes it as "Technical AWS solutions for the problems startups get stuck on."

The team gives the word "startup" a technical meaning. For this plugin, a startup is a setting in which three constraints hold. There is no dedicated platform or security team. Spending has a cost ceiling, and that ceiling is "someone's runway." The deadline is a funding milestone.

Two example problems show the kind of work the plugin covers. The first is isolation for multi-tenant SaaS, meaning software as a service in which several customers, called tenants, share one system. The listing places the enforcement of that isolation in IAM, the AWS Identity and Access Management service, rather than in application code. The second is running a judgment agent, such as a large language model (LLM) acting as a reviewer, inside a continuous integration (CI) path.

The first problem has a matching skill, named multi-tenant-isolation. It is intended for designing tenant isolation for a multi-tenant SaaS on AWS, or for fixing it. The situation it addresses reflects the first constraint in the definition: the team has no dedicated security engineer, and it must still make a cross-tenant leak structurally impossible.